**Comparison: the two phase references in eval-audit-and-sweep**

The eval-audit-and-sweep skill was written as an example exercise for "Picking the Right Model," a workshop at the Code with Claude conference. Its entry file is `.claude/skills/eval-audit-and-sweep/SKILL.md` in the rightmodel folder of Anthropic's anthropics/cwc-workshops repository, among materials that are unmaintained and closed to contributions. For each of its two phases, it sends Claude to a reference file that is to be read before acting.

| | `references/audit.md` | `references/sweep.md` |
|---|---|---|
| Phase | Phase 1, auditing an existing LLM eval | Phase 2, sweeping it across models and parameters |
| Main content | Health-check checklist | Guidance on running the sweep |
| Topics | Task design, harness design, metrics hygiene, grader design including LLM-judge biases | Choosing the grid, instrumenting per-cell metrics, plotting |
| On reporting | Describe findings in measured, non-dogmatic language | State a one-sentence recommendation |

The sweep file also links out to harness-specific companion files where they exist.

What the two files share is their status as guidance. The skill holds only guidance and example snippets, with no runnable scripts, on the grounds that every eval framework has its own structure. Code fragments in the reference files illustrate a pattern and are not drop-in scripts; the instruction, headed "Adapt, do not transplant," is to reshape them for the user's framework. Claude is expected to read the user's eval code, apply the principles it finds in the references, and write whatever glue code that codebase requires.

The guidance is framework-agnostic, so the skill is meant for any eval framework. Its own examples are pytest-based evals, inspect-ai, tau-bench and custom harnesses.